# How to audit and edit the routines in a Slack channel with Claude Tag

Claude Tag's standing work in Slack takes the form of routines, which are jobs such as a scheduled summary, a channel watch or a pull request subscription. You don't need to be a routine's creator to manage it. Every person in the channel can list its routines, reschedule, pause or stop them, and replace them.

**1. See what exists.** Ask Claude "what routines do you have set up in this channel?" or send the command:

```text
@Claude !scheduled
```

The command returns the channel's routines from wherever you send it. A plain-language question asked inside a thread behaves differently: Claude puts that thread's own routines first and may omit the channel's others. From a thread, either say "every routine in this channel" or use the command.

**2. Look at another channel if you need to.** Append a channel mention or a channel ID:

```text
@Claude !scheduled #other-channel
```

Select the channel from Slack's autocomplete so that it becomes a real mention. Claude doesn't accept a name that was only typed out.

**3. Move, pause or stop a routine.** State which routine you mean and what should change:

```text
@Claude move the standup summary to 10am Pacific
```

```text
@Claude disable the Friday rollup
```

**4. Give a routine different work.** Changing the task itself takes two steps. Ask Claude to stop the old routine first. Then go to the channel where the results should post and describe the replacement there, with its schedule and its work in one message.